A developer who wants to pause a deployment and later reverse that uses two separate endpoints in the Claude API's beta Deployments API. Sending POST to the deployment's path plus `/pause` performs Pause Deployment. Sending POST to the deployment's path plus `/unpause` performs Unpause Deployment. In each URL, `{deployment_id}` is filled with the deployment's ID.

```http
# Pause Deployment
POST /v1/deployments/{deployment_id}/pause

# Unpause Deployment
POST /v1/deployments/{deployment_id}/unpause
```